A request to cap session spending on a Claude Managed Agents deployment is rejected if the model of the deployment's agent has no public list price. For a multiagent roster, validation is repeated: whenever a fire of the deployment copies the cap, the entire roster is validated again, and this too fails closed. Both rules govern `budget`, the optional spend ceiling on the Anthropic Terraform provider's `anthropic_beta_deployment` resource.